**`stream.text` prints nothing after I fetch the message**

*Odd one. Using the Claude API Ruby SDK, I call `stream.accumulated_message` to grab usage, then loop over `stream.text`, and the loop never prints. I thought I could read a stream as often as I liked.*

The order is the problem. `stream.accumulated_message` waits for the end of the stream, which leaves it consumed, and `stream.text` yields nothing on a consumed stream. Iterate over the text first and ask for the accumulated message afterward:

```ruby
stream = client.messages.stream(
  model: :"claude-opus-5-6",
  max_tokens: 64000,
  messages: [{ role: "user", content: "Write a haiku" }]
)

stream.text.each { |text| print(text) }

message = stream.accumulated_message
puts message.usage.output_tokens
```

This sequence gives you both the live text and the final usage.